**Same prompt file, two commands, opposite tricks?**

*A teammate claims that loading a system prompt file with `ant` works one way for agents and the reverse for sessions. True?*

Your teammate is right. On `ant beta:agents create`, the `--system` flag sends the path as written, so the reference belongs in a stdin body:

```sh
ant beta:agents create --name "Researcher" --model '{id: claude-sonnet-5-6}' <<'YAML'
system: "@./prompts/researcher.txt"
YAML
```

On `ant beta:sessions create`, it is the stdin body that fails: `agent.system` there sends the path as text. Pass the agent object as a flag instead, with your agent's ID in place of the dots:

```sh
--agent '{type: agent_with_overrides, id: ..., system: "@./prompt.txt"}'
```